Developers who rely on the Claude API to downsize large images meet one exception, where an oversized image produces a validation error and no server-side shrinking takes place. The images affected are screenshots and zoom images sent back as `tool_result` content to the computer use toolset or the browser use toolset. Resize every capture in your own code so it stays within the model's limits. Claude's coordinates then refer to the smaller capture, so convert them back to your screen's dimensions afterward.